An administrator who blocks `*.frame.claudeusercontent.com`, the Artifact host, at Claude Code's self-hosted Agent Proxy has blocked requests to a host, but the Artifact tool itself remains on. Switching the tool off is a separate step, and it happens on the runner, not on the proxy. There, give the value `1` to the environment variable `CLAUDE_CODE_DISABLE_ARTIFACT`.